**How `api/webhook.ts` treats malformed work items**

The `api/webhook.ts` function in the Vercel self-hosted sandbox quickstart (anthropics/claude-quickstarts) checks each work item it pulls from the self-hosted environment's queue. A work item represents a managed-agent session waiting to be run. Any item whose environment is wrong, or whose ID has the wrong shape, is skipped. Bad items are logged and passed over, so one of them cannot wedge the remaining items in the queue.